Lucía, a data engineer, uses two small MCP (Model Context Protocol) servers in some projects and many in others. She has been turning Claude Code's on-demand tool loading off by hand for small projects and back on for large ones.

Threshold mode for tool search handles the switch. With `ENABLE_TOOL_SEARCH=auto`, MCP tools that would otherwise be deferred load upfront while their definitions total under 10% of the context window. At 10% or more, tool search turns on and Claude loads those tools on demand. They can then stay deferred even if the total later falls under 10%.

To choose a different cutoff, she uses `auto:N`, where `N` is a percentage from 0 to 100. This command starts Claude Code with a 5% threshold:

```bash
ENABLE_TOOL_SEARCH=auto:5 claude
```